**Clinical Trial Forecast: group searches through web search**

Clinical Trial Forecast, a skill in Anthropic's anthropics/life-sciences repository, organizes its registry queries by group in registry/queries.json. When a run has no registry connector and no web fetch but may use web search, Claude is told to run a few searches for the query's condition or drug together with its status and phase. The example pattern is:

```
<condition> phase 3 completed trial NCT
```

Only NCT ids (trial registry identifiers) that appear in the results go on the list.